Anyone who learns the URL of an unprotected server can send it requests and trigger its actions, such as reserving a company's meeting rooms. This applies to a remote MCP (Model Context Protocol) server, the kind hosted on the internet so that chat in the Claude app can reach it. The safeguard to put in place ahead of the first real users is a required sign-in.